A backend engineer at a logistics firm has been using Claude Code for simple edits and one-off questions, and she suspects she is only scratching the surface. She wants to know which skills to work on next so the tool does more for her and her team.

The Code with Claude session in San Francisco titled "Beyond the basics with Claude Code" addresses this gap. Its description on claude.com says it covers "the mechanics that separate basic Claude Code use from real leverage," and it names four of them:

1. Doing CLAUDE.md well.
2. Wiring tools in with MCP.
3. Packaging team knowledge as skills.
4. Using auto mode safely.

She can treat these four topics as her study list. The third one, skills, bears on her team goal, since the session presents skills as the way to package what a team knows.